No workspace at a board-game café chain ever used the Google Cloud bucket that was registered last month, yet the script meant to unregister it fails. The developer checks `error.details.error_code` and finds `external_storage_in_workspace_policy`.

The request is the Admin API's delete for an External Storage, Anthropic's record of a bucket for customer-owned storage in Enterprise Frontier Safeguards (beta) on Claude Platform. This code means that the organization's policy lists the bucket. The fix has two parts: remove the bucket from the policy in the Claude Console, then repeat the delete. With the Python SDK:

```python
import anthropic

client = anthropic.Anthropic()

deleted = client.beta.organization.external_storage.delete(
    "estrg_01SDCCSbTxrXDpWc1phhtcfK"
)
print(f"id: {deleted.id}")
```

The delete leaves the bucket and Anthropic's grants in the project. A different code, `external_storage_in_use`, would mean a workspace has used the bucket, which calls for contacting the Anthropic account team.